**Summarizing a file once, with no permission prompt**

To have Claude Code summarize a README in a single call that finishes without asking for permission, pre-approve the Read tool and run the prompt non-interactively in bare mode, the fast-starting mode enabled by `--bare`. Your subscription login won't be used in that mode, so `ANTHROPIC_API_KEY` has to be in the environment first. The resulting command is:

```bash
claude --bare -p "Summarize README.md" --allowedTools "Read"
```